The monitoring graph for a wedding-planning assistant slopes steadily upward: the longer a couple chats about venues and seating, the larger each request becomes and the later the first word appears.

The cause is how an ordinary Claude Messages API conversation works. Each turn uploads the entire conversation again, and the API validates and tokenizes all of it again, including messages that it processed a minute earlier. A message thread, available in beta with the header `message-threads-2026-08-12`, keeps the conversation on the server for a short time so that most of this work covers only the new turn. Requests get smaller, and time to first token stays lower and steadier as the chat grows. The assistant adds `"thread": {"type": "create"}` to its first request, then sends only new messages with `"thread": {"type": "continue", "previous_message_id": "<previous id>"}`.